Procurement at a furniture manufacturer has not decided where the company will buy its Claude access. Microsoft and Google are both on the table. Meanwhile the developer of the assembly instruction writer needs to add request logging and custom retries now, and fears picking a mechanism that exists in only one place.

Anthropic SDK middleware, the hook that runs your code before a request is sent and after its response is received, is designed for logging and custom retries. It is stable on the Claude API and on six other platforms:

- Amazon Bedrock
- Amazon Bedrock (bedrock-runtime)
- Claude Platform on AWS
- Claude Models on Google Cloud (Anthropic managed)
- Claude Models on Google Cloud (Google managed)
- Microsoft Foundry

Both candidates are covered: middleware is stable on Microsoft Foundry and on either form of Claude Models on Google Cloud. The developer can write the logging and retry steps as middleware before the decision is made.